Working with an agent, a sandbox configuration or a session in Claude's beta agent product puts the request under one set of data handling terms. HIPAA eligibility is absent. Zero data retention (ZDR) eligibility is absent too, unless the setup is self-hosted Managed Agents under Legacy ZDR. These terms belong to Claude Managed Agents, and the endpoints they apply to are `/v1/agents`, `/v1/sessions` and `/v1/environments`.